A wedding-photo culling service keeps a `do_not_use` column in its own database to steer new jobs away from an outdated container setup, while albums already being sorted finish on it. One code path forgot to check the column.

Claude Managed Agents can enforce the rule itself. The setup is an environment, the reusable template a session names through its `environment_id`, and archiving it closes it to new work:

```
POST /v1/environments/{id}/archive
```

Once archived, the environment is read-only and no new session can reference it, whichever code path creates the session. Sessions already on it continue, so the albums in progress are unaffected. One difference from the database column matters: the column could be flipped back, and this step cannot. Archive is a terminal state with no unarchive, so the team should point new jobs at another environment first.